**Q: I was going to put the Agent Proxy key, the CA and the TLS files into one Kubernetes Secret to keep things tidy. Any reason not to?**

Yes, the pod needs them split. For Claude Code's self-hosted Agent Proxy (public beta), create three separate Secrets: one for the Agent Proxy key, one for the interception CA (certificate authority), and one for the TLS files. With that split, you can replace one without reading the others.

The proxy's user is the one that reads these Secrets, through each Secret's file mode or through the pod's group. No other workload, and no other container in the pod, may share that group. The example Deployment sets `fsGroup: 10001`, and its image gives the proxy's user a group of its own.